**I'm brand new to Zoom development and trying out their ready-made video interface. What goes into the settings object for the simplest possible session?**

The ui-toolkit/web skill in the partner-built Zoom plugin (anthropics/knowledge-work-plugins) shows a minimal config for the Zoom Video SDK UI Toolkit with four fields: `videoSDKJWT`, `sessionName`, `userName` and `featuresOptions`.

```javascript
const config = {
  videoSDKJWT: "YOUR_JWT",
  sessionName: "test-session",
  userName: "User",
  featuresOptions: {
    video: { enable: true },
    audio: { enable: true }
  }
};
```

The first three fields carry the authentication token, the name of the session and the name of the user. The `featuresOptions` object switches features on, here video and audio, each with `enable: true`. The strings "YOUR_JWT", "test-session" and "User" are placeholders, so replace them with your own values.